A bookkeeping app wants to log how much its invoice-sorting agent has cost every time the agent stops working. The developer currently fires an extra lookup after each stop and wonders whether jobs that run out of allowance need special handling.

The event stream of Claude Managed Agents (beta) already delivers the figure. A session emits a `session.usage` event, a snapshot of cumulative usage and tracked list cost, immediately before it goes idle, whatever the stop reason.

Reaching a session budget, the hard spend cap, follows the same rule. A `session.usage` event always comes directly before the `session.status_idle` event whose `stop_reason` is `budget_reached`. The app can keep the most recent `session.usage` event and write its `list_cost` to the log when `session.status_idle` arrives. One handler covers budget pauses and every other reason for going idle.